**June 9, 2026: agents on a schedule**

API accounts gained a way to run agents on a recurring timetable on June 9, 2026. That day, Anthropic published a changelog entry titled "Run Claude Managed Agents on a schedule" and labeled it Beta. The capability it introduced, offered as a public beta, is called scheduled deployments, and it belongs to Claude Managed Agents.